The Bird plugin in the Claude marketplace authenticates users through a sign-in: they sign in with Bird at the moment they connect. Bird's listing notes that this leaves "no API key to paste and no secret sitting in a config file." Claude gets only the permissions the user already holds, and the user can revoke those permissions from their Bird profile.